**Requiring members of several organizations to switch in Claude Desktop**

A person can belong to more than one organization, and an organization can make such members switch to it in Claude Desktop. The control for this is labeled "Require this organization in Claude Desktop". If the setting stops being set for the organization, the requirement is off, and the Compliance API activity feed shows this as a null `current_value`. Changes are listed in the `updates` array of a `ClaudeOrganizationSettingsUpdated` activity under the type `claude_desktop_organization_required` (`ClaudeDesktopOrganizationRequired`).